A market research agent makes many search calls and reasons after each result. Hoping never to cut that reasoning short, its developer entered an enormous number as the thinking allowance. The Claude API responded with a 400 `invalid_request_error`:

```text
`thinking.budget_tokens` should not exceed maximum possible tokens in the context window.
```

The agent uses extended thinking, which sets a fixed budget in `budget_tokens`, together with the `interleaved-thinking-2025-05-14` beta, which allows thinking after tool results on the models where interleaving works. With that beta, the budget can't be larger than the model's context window.

The developer should lower `budget_tokens` to the context window size of the model in use, or less. This is a separate error from the one about `max_tokens` needing to exceed the budget, which occurs when interleaving isn't in effect.